**Q: I run a `coordinator` agent in Claude Managed Agents and want it to ask a couple of other models for advice partway through a turn. Possible?**

You can add one such model, not two. A `coordinator` roster, the `agents` list under `multiagent` in the beta Create Agent endpoint (POST `/v1/agents`, header value `managed-agents-2026-04-01`), allows a single advisor entry, which is a model the session's primary thread may consult mid-turn:

```json
{"type": "advisor", "model": "<Claude model ID>"}
```

The entry occupies the roster name `anthropic.advisor`. Its `model` is a Claude model ID of 1 to 256 characters, and that model must be permitted as an advisor for the model your agent runs on. Anthropic recommends `multiagent_20261001` instead of `coordinator`; that type has its own `advisor` member.